Two causes are the ones to check first when an earlier month looks different on a second pull of a project report from the Usage and Cost Analytics API on Claude Platform (beta header `analytics-usage-cost-2026-08-24`). One only redistributes: some usage dated before December 15, 2026 (UTC) can change projects, and the organization-wide total stays where it was. The other alters the amounts themselves. If the total for the organization is different as well, usage and cost were updated later, which the API permits under its data freshness rules.